Classifying one piece of text against a set of moderation rules takes two steps in the Anthropic Python SDK: merge both into a prompt, then send it. Here `prompt_template` is a string with `{guidelines}` and `{user_text}` slots, `client` is an `Anthropic()` client, and `MODEL_NAME` is `"claude-haiku-5-5"`. The request runs at low effort with a 1024-token cap.

```python
prompt = prompt_template.format(user_text=user_text, guidelines=guidelines)
response = client.messages.create(
    model=MODEL_NAME,
    max_tokens=1024,
    output_config={"effort": "low"},
    messages=[{"role": "user", "content": prompt}],
)
```

The Claude Cookbook recipe "Building a moderation filter with Claude" (March 3, 2024) wraps both steps in a function called `moderate_text(user_text, guidelines)`.